Catching creative fatigue "before it costs you" is one of the jobs that the Claude marketplace listing assigns to Adspirer Social Ads. The same listing says the agent tests ad creative and that it both drafts and refreshes primary text and ad copy. Deciding who sees the Meta and TikTok ads is covered too: lookalike audiences, custom audiences and retargeting are the methods Adspirer Social Ads uses to build and refine targeting.